One KMS key encrypts both the retained data and the readable files in an Enterprise Frontier Safeguards (EFS) bucket, so users allowed to decrypt must have S3 access confined to five folders: `transcripts/`, `review-cases/`, `review-responses/`, `review-summaries/` and `review-notices/`. Within that boundary, their IAM policies allow `kms:Decrypt` on the key, `s3:GetObject` for reading, and `s3:ListBucket` restricted by an `s3:prefix` condition. Reading a file's history adds `s3:ListBucketVersions` and `s3:GetObjectVersion`, bounded the same way.